**`cma-server-db`: the default home of the database password**

`cma-server-db` is a Secret in Kubernetes deployments of self-hosted Claude Managed Agents. A default install stores the database password in it. Ahead of an upgrade, you check that `pg_dump` on your upgrade machine can connect to the database, and the password in this Secret is the one to use for that check.